# Exercise: trace a `runc` configuration to its evidence in self-hosted Claude Managed Agents

A colleague reports that your Kubernetes install of self-hosted Claude Managed Agents now runs sandboxes under `runc`, the standard container runtime. You are handed two files. The first is `runc.yaml`, applied with `kubectl apply -f runc.yaml`:

```yaml
apiVersion: node.k8s.io/v1
kind: RuntimeClass
metadata:
  name: runc
handler: runc
scheduling:
  nodeSelector:
    cma.anthropic.com/sandbox-node: "true"
  tolerations:
    - key: cma.anthropic.com/sandbox-node
      operator: Equal
      value: "true"
      effect: NoSchedule
```

The second is an excerpt from the sandbox values file, `cma-values.yaml`:

```yaml
runtimeClass:
  name: runc
  create: false
```

**Questions**

1. What has to happen before you inspect sandbox pods?
2. Which command confirms the handler?
3. How do you see the runtime and node of a sandbox?
4. Why is `scheduling` present, and what does `create: false` do?

**Answers**

1. Run a session, so that a sandbox starts.
2. Use `kubectl get runtimeclass runc`. The handler that it shows should be `runc`.
3. List the pods in the `cma` namespace that carry the label `anthropic.com/role=sandbox`:

```bash
kubectl -n cma get pods -l anthropic.com/role=sandbox \
  -o custom-columns=NAME:.metadata.name,RUNTIME:.spec.runtimeClassName,NODE:.spec.nodeName
```

   A correct setup shows the session's pod with `runc` under `RUNTIME`. Under `NODE` it shows a sandbox node, meaning one that was given the label `cma.anthropic.com/sandbox-node=true` and the taint `cma.anthropic.com/sandbox-node=true:NoSchedule`.

4. Without the `scheduling` block, sandboxes can end up next to your other workloads, so it must be kept. On Amazon EKS, `create: false` stops the chart from creating a class of its own, and `name: runc` names the class that sandboxes use.